Three fast tests show whether the basics of a Zoom Video SDK React Native integration work. First, issue a token and join a session, and see the flow succeed once from end to end. Second, publish and subscribe to audio and video, and confirm that the expected callbacks arrive. Third, leave and rejoin, and check that no listener or stream state has leaked. The partner-built Zoom plugin for Claude calls these its "Quick Probes" in the Video SDK React Native 5-Minute Preflight Runbook.